**I'm estimating costs. If Claude Fable 5.2 declines partway through and a backup model finishes, what am I charged?**

With server-side refusal fallbacks, the opt-in Claude API beta (`server-side-fallback-2026-07-01`) that re-runs a declined request on another model in the same call, there are two parts to count. A mid-stream decline is billed at normal rates. The rescue, meaning the fallback model's run, is billed at that model's own rates.

For example, with `claude-fable-5-2` as the requested model and `claude-opus-4-8` in `fallbacks`, the rescue is charged at `claude-opus-4-8` rates. Cache repricing is applied automatically. The statement about normal rates concerns declines that happen mid-stream, after output has begun.